**Q: Am I right that attaching a floor plan in Claude for Manufacturing doesn't save anything straight away, and that I have to approve it first?**

That is correct. The `daily-production-report` skill sets up a floor layout under the rule "two turns, never one", which it shares with the plugin's `onboarding` skill and `shared/approval-gates.md`. Turn 1 shows the proposed layout and asks; turn 2 saves it. Your yes covers only the matches that were shown with both spellings, meaning the label on the drawing and the asset name in the data, and nothing else. The setup turn is attended and happens once per site. It runs when you attach a floor plan, or when you ask for a floor view and no layout is on file.